**Briefing for the two people who test an MCP tunnel before a removal**

An install of a Claude Enterprise MCP tunnel must not be stopped until a remaining install has been shown to serve calls. The only reason to skip the test is that calls already fail on every install.

**For the organization member**

1. Open your connector settings in claude.ai and find the connector.
2. Click **Connect** and sign in.
3. Ask Claude to use one of the connector's tools, and tell the administrator right away.
4. Repeat the call when asked.

**For the administrator**

Read the `mcp-proxy` log within 2 minutes of the call. Target a remaining install, with its own cluster context, name and directory.

Helm:

```bash
kubectl -n mcp-tunnel logs -l app.kubernetes.io/component=gateway \
  -c mcp-proxy --prefix --tail=-1 --since=2m | grep "request completed"
```

Docker Compose:

```bash
docker compose logs --since 2m mcp-proxy | grep "request completed"
```

Pick the line with the connector's hostname in `request_host`. The `status` value on that line is what your MCP server answered.

| What you see | Meaning |
| --- | --- |
| `200` or `202` at the time of the request | The tunnel works |
| `401` before sign-in | Normal |
| No line, or another status for the call | Find where the request failed |

**When to stop repeating**

With several clusters or hosts, the general rule is to read the log on each and repeat the call until each one shows a new line. A procedure that names the install to test overrides that rule. The removal procedure does so: you are finished when a remaining install logs `request completed` with status `200` or `202`. A success in the departing install's log doesn't count.